Tracing a trade-study score back to its origin requires a citation on each cell of the matrix. For a number taken from test data or a simulation report, that means naming both the document and the particular result within it. For a number taken from the `design-space-explore` skill's variant manifest, it means giving the variant ID plus the field used, under `properties` or `analysis_results`. A score lacking any citation is regarded as merely an assertion by the skill that sets these rules, trade-study-report in Anthropic's Claude for Manufacturing plugin.